**`ccr_agent_proxy_provisioning_link_enabled`**

`ccr_agent_proxy_provisioning_link_enabled` is a Compliance API activity type, returned by `GET /v1/compliance/activities`. It means an organization owner enabled a credential that a teammate had submitted via an agent proxy provisioning link, the one-time link for adding a credential to a Claude Code agent proxy profile. The disabled rule created at submission was switched to enforce, so the credential now takes traffic. That rule is given in `rule_id` (for example `"apr_01HX..."`), and the activity also carries `credential_id`, `link_id` and `profile_id`.